**Mocking the compaction endpoint for tests: which fixtures do I need?**

*Was going to do one 200 and one 500.*

A failed summary is a 200 as well, so you need two 200 fixtures. On-demand compaction on the Claude API (beta `compact-2026-09-04`) answers in one of two shapes. On success, `stop_reason` is `"compaction"` and `content` holds a single signed `compaction` block and nothing else. When no summary could be written, `content` is empty and `stop_reason` is whatever the summarization call itself ended with, for example:

```json
{"content": [], "stop_reason": "max_tokens"}
```

Assert that your code drops old messages only for the first shape. With the second there is no block to put in their place.